Aisha, chief of staff at a game studio, is planning how to introduce @Claude, the agent people tag in Slack. Her list has three items: hook it up to an outside tool, give it the studio's code and house instructions, and decide how much access it gets as teams come on board.

The `config-guide` skill in the `claude-tag-troubleshoot` plugin has a reference file for each item.

For the outside tool, `connections-and-presets.md` covers presets, connections (OAuth / MCP) and how to install one.

For the code and instructions, `github-and-instructions.md` covers GitHub repositories and custom instructions.

For the access plan, `best-practices.md` covers profile layout, read-only versus read/write access, and rollout.

All three sit next to the skill's `SKILL.md`, an index that has Claude read whichever file fits the question being asked.